Claude's PubMed connector handles both searching and looking up article details. Searches for research articles can be built on keywords, authors, journals or advanced query syntax. For a given article, the connector returns metadata that includes the abstract, the authors, the publication date, citations and a link to the full article. A prompt such as "Find recent studies about immunotherapy for melanoma" uses the search side, while "When was that paper published?" draws on the metadata.